**"Sign-in for `<server-name>` timed out."**

Claude Desktop on 3P (third-party) shows this message when a sign-in to a plugin's remote MCP server times out, which happens if the `claude://` link doesn't reach the app within five minutes. One cause to check is a browser that doesn't open the link. A browser policy may block `claude://` links, or the user may not let the browser open Claude Desktop.